**What not to send back when resuming**

A Claude response that pauses mid-sentence leaves a fragment such as "An ind". An application can read that fragment, but it keeps the fragment out of the `messages` of the resuming request: only complete blocks return, along with the resumption token. In Resumable Messages (beta, Claude API), the fragment is reported as an item like the one below, inside the purely informational field `incomplete_content`.

```json
{ "type": "incomplete_text", "text": "An ind", "citations": null }
```